`effort` placed in the `model` object of an `agent_with_overrides` value sets the effort level for a single Claude Managed Agents session. `agent_with_overrides` is the form of the `agent` parameter that replaces parts of an agent's configuration at session creation without versioning the agent. The level has to be one that the named model supports, and otherwise the request returns a 400 error. Since the `model` object is replaced in full, this Python SDK example also clears any `inference_geo` pin that the agent had.

```python
session = client.beta.sessions.create(
    agent={
        "type": "agent_with_overrides",
        "id": agent.id,
        "model": {"id": "claude-opus-5-6", "effort": effort_level},
    },
    environment_id=environment_id,
)
```